A game studio's administrator, Dana, has a mixed fleet: some machines run a current Claude desktop app and others are well behind. She wants HTML files opened in SSH and WSL sessions to stop running scripts on all of them.

The managed setting `disableRemotePreviewScripts` does this, with version limits. The Browser pane honors it from Claude Desktop v5.1231.0, and the file pane from v7.37095.0.

For versions before v5.1231.0, Dana also sets `disableBrowserExternalNavigation` to stop scripts in the Browser pane's HTML previews. That second key costs more. It turns off external browsing too, which `disableRemotePreviewScripts` leaves alone, and it affects Cowork and chat, so she checks those effects before deploying it.

The first key goes in managed settings like this:

```json
{
  "disableRemotePreviewScripts": true
}
```